**Q: Same skill name twice in our bootstrap `skills` array for Claude for M365. Which one wins?**

The last entry supplies the skill, and the first entry supplies its position. This applies to admin-provisioned skills that a bootstrap endpoint returns to the Claude Office add-ins on a third-party deployment (Bedrock, Vertex AI, Foundry, or an LLM gateway). The add-in keeps one skill for each name.

```json
{
  "skills": [
    { "name": "budget", "description": "Old", "url": "https://skills.example.com/budget-v1.zip" },
    { "name": "memo", "description": "Memos", "url": "https://skills.example.com/memo.zip" },
    { "name": "budget", "description": "New", "url": "https://skills.example.com/budget-v2.zip" }
  ]
}
```

From this response the add-in keeps two skills. `budget` comes first, using the third entry (`budget-v2.zip`), and `memo` comes second. Position matters because only the first 200 skill names in array order are kept.